A screenwriter upgraded to Claude Max expecting never to see a limit message again. During a marathon rewrite, she hit one anyway, and later in the week she found Fable capped while other models still worked.

Claude Max is not unlimited. It has three usage limits: a five-hour limit, a weekly limit that applies across all models, and a separate weekly limit for Fable. Her first stop was the five-hour limit; the second was Fable's own weekly cap. Beyond these, Anthropic may apply additional limits at its discretion to manage capacity and keep access fair for all users, such as weekly and monthly caps or limits on model and feature usage. Anthropic doesn't guarantee uninterrupted service. If she regularly needs more usage, the Ultra plan is the next option.